To verify a new model restriction, Beatriz, an operations lead at a marketing agency, opened the model menu on claude.ai and saw the blocked model greyed out. She took a screenshot and was about to mark the task as finished.

The screenshot shows less than she needs. Claude Code's model pickers on claude.ai and in the Desktop app hide or grey out models excluded by the organization's `availableModels` allowlist. That picker state is a convenience for users, and it doesn't enforce the allowlist.

Enforcement depends on delivery, because each Claude Code surface enforces the allowlist it receives. Beatriz should confirm that the list reaches every surface her staff use, through server-managed settings from the admin console or through MDM or managed settings files. Cloud sessions on Anthropic-managed VMs, for instance, need server-managed settings, since files deployed to a device don't reach them.